**New release won't start with a plain HTTP identity provider**

If self-hosted Claude Managed Agents fails to start after an upgrade from 0.17.0 or earlier, check whether an identity provider is still configured with an HTTP address. The new release requires HTTPS there and makes an exception for the mock sign-in provider from the quickstart. Look for any `issuer_url` that begins with `http://`, and move that provider to HTTPS while the old release is still running.